**`origin` on `SDKResultMessage`**

`origin` is an optional field of type `SDKMessageOrigin` on the TypeScript Agent SDK's result message. It describes the user message that triggered the result, using the origin Claude Code assigned to that message, and it is not a copy of the `origin` your app sent. If Claude Code assigned none, the field is missing. That happens, for example, when you start a turn with a message that has neither `origin` nor `isSynthetic`, and on results such as startup errors that are emitted before any user turn.